**Declaring speed and `inference_geo` support for a self-hosted model**

An operator who adds a model to the catalog of a self-hosted Claude Managed Agents server has to state whether that model accepts `speed: "fast"`. The requirement is lifted only for an ID made of a known model's ID, a hyphen and further text. A separate field records whether the model takes `inference_geo`. Both go in the model's `models.settings` entry in the settings file: `inference_geo_supported` for `inference_geo`, and `fast_supported` for the speed value.